Some eval failures ruin a hill-climb without any visible error, and each check that gates round 1 corresponds to one that has done so. Because these checks are mandatory, a developer tuning a Claude-powered app might mistake them for the complete review. They are a selection from the longer eval audit checklist, which still has to be run in full. In `/claude-api hillclimb` this must-pass subset is Step 0.5, titled "Prove the eval can be climbed."